**When the project-level `env` block applies in Claude Code**

The `env` block in a project's `.claude/settings.json` or `.claude/settings.local.json` takes effect late in an interactive Claude Code session: only after the first-run wizard and the trust prompt. An LLM gateway credential stored there is therefore not available during first-run setup. The CLI has no credential of its own at that point, so Claude Code asks you to log in, even though a curl test against the gateway succeeds. Places read before first-run setup include a shell export, the `env` block in `~/.claude/settings.json`, and managed settings.